A medical billing company assigns codes to patient visit notes with the Claude API and wants Claude Fable 5.2 for the job. An engineer suggests switching on 30-day retention in a workspace and testing with a few real notes.

Those notes are protected health information (PHI), so the test has to wait. Claude Fable 5.2 is a Covered Model, requiring 30-day data retention unless the organization qualifies to use it with zero data retention (ZDR). If the company's Business Associate Agreement (BAA) covers PHI only when ZDR is used, PHI must not pass through a workspace with 30-day retention.

To use PHI with a model that requires 30-day retention, contact Anthropic support (`support.claude.com`) or the account team about a separate HIPAA-ready organization. Send no PHI until they confirm that this organization is ready.